**Q: We copy-pasted one thinking budget into every Claude Opus 4.5 endpoint, from ticket tagging to architecture reviews. How would you go about tuning these properly?**

Split them by task size, then measure. For extended thinking, the deprecated Messages API mode where you set `budget_tokens`, start near 1,024 tokens for short tasks like ticket tagging. That figure is also the minimum allowed. For complex tasks like architecture reviews, start at 16,000 or more, keeping the budget below `max_tokens`.

Treat those as starting points and adjust from your results. Each response reports how much thinking Claude used in `usage.output_tokens_details.thinking_tokens`, which you can compare with the budget you set. Bigger budgets allow more reasoning, with diminishing returns and added latency.